While tidying a repository, an open-source maintainer finds an old guard script that a contributor wrote to stop risky tool calls. It prints `{"decision": "block", "reason": "Not allowed"}`, and she wants to know whether that format is current.

It is not. For Claude Code `PreToolUse` hooks, which run before a tool call, the top-level `decision` and `reason` fields are deprecated. Their replacements go inside a `hookSpecificOutput` object: `decision: "approve"` becomes `permissionDecision: "allow"`, `decision: "block"` becomes `permissionDecision: "deny"`, and `reason` becomes `permissionDecisionReason`. The script's output should read:

```json
{
  "hookSpecificOutput": {
    "hookEventName": "PreToolUse",
    "permissionDecision": "deny",
    "permissionDecisionReason": "Not allowed"
  }
}
```

The values change as well as the field names, so moving `"block"` or `"approve"` into the new field is not enough. This deprecation concerns `PreToolUse`; other hooks that use a top-level `decision` field are a separate matter.